**Updating a memory only if its text still matches what you read**

To make a change to a memory in a Claude API memory store (beta) depend on its stored text, take the hash returned when you last read or listed it and send it with the update. The value must be exactly 64 hexadecimal characters in lowercase (`^[a-f0-9]{64}$`). A mismatch makes Update a Memory fail with status 409. The hash goes in the `content_sha256` field of the `precondition` object, whose `type` is also `"content_sha256"`:

```json
{
  "content": "Revised notes",
  "precondition": {"type": "content_sha256", "content_sha256": "<previously returned hash>"}
}
```